Message Batches on the Claude API can't bill a customer through Linked billing, the beta feature of Claude Platform OAuth that lets your customers pay for Claude usage in your product through their own Claude organization. Every request in a message batch has to be one that your own organization pays for. There are two ways to send it like that: set `bill_to` to `self`, or omit the `billing_policy` field. Either way, Anthropic bills the request to you as usual.